`migrate.grantTo` belongs in the values file of a Kubernetes deployment of a self-hosted Claude Managed Agents server. Set it to the name of the servers' database role and apply the change when that role lacks privileges on the new risk detection tables. On Kubernetes, applying the change also runs the database migration, which is the fix when the startup log has `the database has not applied`.